**Zoom Apps SDK, APIs seem to be missing. Where do I start?**

Start with app type and running context, which is step one of the Zoom Apps SDK 5-Minute Preflight Runbook in the partner-built Zoom plugin (anthropics/knowledge-work-plugins repository). First confirm that the app's type in the Zoom Marketplace is Zoom App. Then confirm that the app is running in the context you expect. The running context says where in Zoom the app is open, with values such as `inMeeting`, `inMainClient` or `inWebinar`.

This check suits your symptom because, as the runbook notes, a context mismatch often looks like missing APIs. The APIs can appear absent when the real problem is that the app is running in a different context from the one you planned for.